# Lecture Notes: How the Anthropic Go SDK Models "One of Several Shapes"

A union is a value that takes exactly one of several forms. An entry in the `Tools` list of a Messages request is an example, because it might describe a custom tool or the bash tool. For requests, the Anthropic Go SDK expresses a union as a struct with one field per variant, each name starting with `Of`.

**Writing.** Only one `Of` field may be non-zero, and the SDK serializes that field.

```go
bash := anthropic.ToolUnionParam{
	OfBashTool20250124: &anthropic.ToolBash20250124Param{
		Type: "bash_20250124",
		Name: "bash",
	},
}
```

A custom tool goes in a separate `ToolUnionParam` through `OfTool`. It never shares one with the bash variant.

**Reading and changing.** The union struct has methods that reach its subproperties. Each gives back a pointer to the value when the value is present, so guard the write with a nil check. Here `animal` is an illustrative union with `OfCat` and `OfDog` variants:

```go
if address := animal.GetOwner().GetAddress(); address != nil {
	address.ZipCode = 94304
}
```

**Restoring from raw JSON.** The usual lossless way to rebuild parameters pairs `UnmarshalJSON` with `param.SetJSON` (SDK v1.20.0 or later), a function that attaches raw JSON to a value. A value that is itself a union, such as one `ToolUnionParam` or one `MessageParam`, is the exception. A variant filled by `UnmarshalJSON` takes precedence, and the SDK sends it instead of your bytes. Leave that call out:

```go
var msg anthropic.MessageParam
param.SetJSON(raw, &msg)
```